**Q: My prompt-logging hook in Claude Code recorded entries at times when I hadn't typed anything. It's on `UserPromptSubmit`. Why would that happen?**

Despite its name, `UserPromptSubmit` is not limited to text that you type. This Claude Code hook event fires when a prompt is submitted, before Claude processes it, and it also fires on turns that Claude Code starts on its own. Those self-started turns can account for the extra log entries.

It is a per-turn event, and its timing makes it the place to look at a prompt ahead of Claude's processing. Any handler you attach should allow for the possibility that no person submitted the prompt for that turn.